**Q: We run Claude Agent SDK agents in throwaway containers. Can the conversation transcripts go to our own storage so a later container can pick them up? Any gotchas?**

Yes. Attach a session store adapter, named `sessionStore` in the TypeScript SDK and `session_store` in the Python SDK. With it attached, the SDK mirrors transcripts to your own backend, and another host can resume those sessions. This gets around the fact that session files are otherwise local to the machine that created them.

Watch the working directory. The key used to look a session up in the store derives from it, so the later container must resume from a `cwd` that matches the original run's. Give both runs the same `cwd` and pass the session ID to `resume`.